Workload Identity Federation's setup steps (registering an issuer, a service account and a federation rule in the Claude Console) are meant for workloads whose requests go straight to the Claude API. They are not the route for reaching Claude through a cloud platform's own endpoint, where that platform's credentials are used instead. As an example, a workload calling Claude Models on Google Cloud (Anthropic managed) authenticates with Google Cloud credentials.